While Claude Sonnet 5.6 works through a tangled workbook, a spreadsheet add-in cycles canned phrases such as "Crunching numbers" on a timer. Users have noticed that the phrases bear no relation to what is happening, and the developer wants labels that reflect the real work.

Thinking titles fit this. They are short titles that Claude Sonnet 5.6 can stream to say what it's working on, meant for showing progress in an interface. The thinking display setting that requests them is:

```text
display: "titles"
```

The add-in can show each title in its sidebar as it arrives and drop the timer. Two conditions apply. Titles come in place of the thinking summary, so a request doesn't get both, and the feature is in beta on Claude 4 and later models.